Suppose an MCP (Model Context Protocol) tool call runs as a task, so that its status and result can be fetched later, and it depends on an elicitation. The elicitation is required to carry the same task ID as the tool call's task. The rule extends to every request, notification and response related to a task, and the carrier is a key in `_meta`:

```json
"_meta": {"modelcontextprotocol.io/related-task": {"taskId": "<id>"}}
```

SEP-1686 defines `modelcontextprotocol.io/related-task`. The proposal dates from 2025-10-20 and is kept as history of the `2025-11-25` specification's experimental tasks feature.